Priya has inherited her team's infrastructure configuration and wants to see, from inside Terraform, which certificates have been registered for one of their Anthropic tunnels. She only needs to read them.

The Anthropic Terraform provider, which manages an Anthropic organization and its Claude Managed Agents resources as code, includes a data source for this: `anthropic_beta_tunnel_certificates`. It lists the certificates registered against a tunnel and returns them in `items`, a read-only list of attribute objects with one entry per certificate.

```hcl
data "anthropic_beta_tunnel_certificates" "inherited" {
  tunnel_id = "tnl_..."
}
```

Priya does not write `items` in her configuration, since the data source fills it in. She should also keep in mind that the provider is in public beta, and Anthropic warns that breaking changes may require updates to her configuration.